# Briefing: three common pitfalls in Common Room prospecting

**Background.** The GitHub repository anthropics/knowledge-work-plugins holds a partner-built Common Room plugin with a prospect skill. The skill's Common Room Prospector usage guide rests on a split that it marks as critical. Net-new companies are `ProspectorCompany` objects, and accounts already in Common Room are `Organization` objects. Because the two have different fields and different filter sets, the guide says they must never be conflated. It also names three common pitfalls and pairs each with an instruction for Claude.

**Pitfall 1: conflating object types.** This is the critical split applied to output. The guide's wording is: "Never mix ProspectorCompany and Organization results in the same list." A list holds either net-new companies or workspace accounts.

**Pitfall 2: not scoping to "My Segments".** The rule applies when Claude queries `Organization` records. Those queries should be scoped to the user's segments, and the guide describes this scoping as the default.

**Pitfall 3: over-filtering.** The trigger is a search that returns under 5 results. The remedy the guide prescribes is for Claude to suggest relaxing one criterion.

**How the three relate.** Each pitfall concerns a different property of the result list. The first governs what kind of record may appear in it, the second governs which workspace accounts an `Organization` query covers by default, and the third governs what Claude proposes when the list comes back very short. The segment rule names `Organization` queries specifically, while the over-filtering rule is stated without reference to either object type.